**Why the first inline tool missed the cache**

A full cache miss on the first tool defined in a system message, or a 400 error when all tools are deferred, can trace to the same setup on the Claude Messages API: every entry in `tools` has `defer_loading: true`. The 400 is lifted only when the request carries the beta header `inline-tools-2026-09-15` and has a `tool_addition` block in `messages`. Even then, that first by-value definition changes the start of the rendered prompt and misses the cache once. Both outcomes are avoided by leaving one non-deferred tool in `tools`, and a tool search tool qualifies.